Whether a seat comes with a usage cap is what separates two Claude Enterprise billing models. If seats have no usage limit, the seat fee buys access alone, and everything the team consumes is charged on top at standard API rates, the organization is on the current usage-based Enterprise plan. If each seat has its own usage limit, the organization is on an older seat-based Enterprise plan with Standard and Premium seats, a model that ends for it at the next contract renewal.